**Can I just overwrite the sandbox credentials file in place?**

*Rotating a Linked billing customer's OAuth token in an agent sandbox, Python. Worried the agent reads mid-write.*

Don't overwrite in place. Write a new file with mode `0600`, then rename it over the old one, so the agent never reads half a file. Run this in the sandbox as the agent's user:

```python
import json
import os
import tempfile
from pathlib import Path


def write_credentials_file(
    config_dir: Path, profile: str, token: str, expires_at: int
) -> None:
    credentials_dir = config_dir / "credentials"
    credentials_dir.mkdir(mode=0o700, parents=True, exist_ok=True)
    body = {"type": "oauth_token", "access_token": token, "expires_at": expires_at}
    handle, temporary_path = tempfile.mkstemp(dir=credentials_dir)  # mode 0600
    with os.fdopen(handle, "w") as temporary_file:
        json.dump(body, temporary_file)
    os.replace(temporary_path, credentials_dir / f"{profile}.json")
```

`mkstemp` creates the `0600` file, and `os.replace` performs the rename. Linked billing, where each customer's token bills only that customer, is part of the Claude Platform OAuth beta.